Before offering a file upload in Zoom Video SDK for Web chat, an app can answer two questions: is file transfer turned on, and what is the maximum file size? The size limit is the `maxFileSize` field of the settings object that `chatClient.getFileTransferSetting()` returns. The on-or-off answer comes from `chatClient.isFileTransferEnabled()`.

```javascript
const chatClient = client.getChatClient();
if (chatClient.isFileTransferEnabled()) {
  console.log(chatClient.getFileTransferSetting().maxFileSize);
}
```